A nurse who advises a coaching program worries about what happens if a participant types something medically concerning to an AI and no person sees it. Wondr Health's AI coach Wonda handles this with a safety subagent, a second agent that runs in parallel with the coaching conversation. At every turn, it checks the input and the conversation history for three things: clinical risk, off-topic behavior and escalation triggers. Claude Sonnet does the detection of escalation scenarios. When the subagent fires, it automatically creates a Zendesk ticket containing the risk level and a full conversation summary. That ticket is gated for human coach follow-up based on severity, which is how Wonda escalates a conversation to Wondr's human coaches.